**Q: I've been writing long prompts telling Claude to show where its answers come from. Why did Anthropic build a dedicated feature for that?**

Anthropic built Citations, announced on June 23, 2025, to address a specific need in AI applications: verifying the sources behind AI-generated responses. Your approach is the one Anthropic describes as the earlier practice. Developers relied on complex prompts that instructed Claude to include source information. According to Anthropic, that often resulted in inconsistent performance and a significant investment of time in prompt engineering and testing. Citations is an API feature that has Claude reference the exact sentences and passages it draws on, and it was announced for the new Claude 3.5 Sonnet and Claude 3.5 Haiku.